Tenant restrictions in Claude for Government reach only the traffic that passes through the agency's network appliance. A request that takes another path, for example from a device that is off the network, does not carry the `Anthropic-Allowed-Tenant-Ids` allowlist header and is not restricted. Agencies should therefore pair the feature with their existing controls that ensure managed devices route through the appliance.